**Container field won't take a plain string**

*Go SDK. Answering a pending programmatic tool call, `Container: id` doesn't compile. Correct form?*

`Container` on `anthropic.MessageNewParams` is a union type, so the id has to be wrapped. After a pending programmatic tool call (a call from code execution to your custom tool, returned as a `ToolUseBlock`), use the `OfString` variant of `anthropic.MessageCreateParamsContainerUnion`:

```go
id := response.Container.ID
next := anthropic.MessageNewParams{
    Model:     "claude-opus-5-6",
    MaxTokens: 16000,
    Container: anthropic.MessageCreateParamsContainerUnion{OfString: anthropic.String(id)},
    // Tools, Messages
}
```

The Claude API rejects this follow-up if the container id is missing, and the user message in it must hold only `tool_result` blocks. The union's other variant, `OfContainers`, is the one that loads Agent Skills. No beta namespace or header is needed for programmatic tool calling in the Anthropic Go SDK.